# Troubleshooting: a folder is unavailable in a Cowork project

A Cowork project in Claude Desktop mounts its local folders when a session starts, so that Claude can read and write in them. When a folder isn't available, match the symptom to one of these causes.

**The session started without a folder, and the app said so.**
Check whether the project reaches that folder through a symbolic link. The folder isn't mounted when two things are true together. First, the link sits inside another of the project's folders, or inside a folder that a Cowork task on your task list uses. Second, the link leads outside that folder. For example, a project has `~/reports` and also `~/reports/archive`, where `archive` is a link to `~/old-data`. The fix is to replace the linked entry in the project with the actual folder, here `~/old-data`.

**One subfolder of a connected folder can't be read or changed.**
It may be protected. Cowork can't read or change certain folders, among them `~/.ssh` and some folders that other apps start programs from, even when a folder above them is connected. Adding the protected folder to the session on its own is not possible either.

**Some dragged items didn't appear in the project.**
Read the app's message. It names up to three of the files or folders that couldn't be added and gives a count for the rest, so more items may be missing than the names shown.

**Nothing from the drag was added.**
Look for a `\\server\share` path among the items. One such path stops the whole set from being added. Drag the other items again without it.